Consistent feedback across a team or project is the purpose of saved prompts, which users of the writing platform Lex can create and share with others. For tightening prose and keeping to style guidelines, Anthropic's case study describes a separate Lex feature, style and brevity checks, in which the suggestions for streamlining text come from Claude.